**Questions and answers for developers setting up the Claude Financial Data Analyst**

*What is being set up?*
The Claude Financial Data Analyst is Anthropic's quickstart for chatting with Claude about financial data and viewing interactive charts.

*How do I get the code and its dependencies?*
The README gives three commands, which clone the repository, change into the project folder and install packages.

```bash
git clone https://github.com/anthropics/anthropic-quickstarts.git
cd anthropic-quickstarts/financial-data-analyst
npm install
```

*Where does the Claude API key go?*
It goes in a `.env.local` file that you create in the root directory. The variable is named `ANTHROPIC_API_KEY`, and the value shown here is a placeholder for a real key.

```env
ANTHROPIC_API_KEY=your_api_key_here
```

*Which command starts the application, and at what address?*
Running `npm run dev` starts the development server. The result is then visible in a browser at http://localhost:3000.

*What will I find in the frontend code?*
It is built with Next.js 14 and React, along with TailwindCSS and Shadcn/ui components. Data visualization relies on Recharts, and PDF processing relies on PDF.js.

*What does the backend use?*
The backend stack has three parts: Next.js API Routes, the Edge Runtime and the Anthropic TypeScript SDK. The SDK is the package `@anthropic-ai/sdk`, at version 1.x.